Managing clients, assigning websites, generating magic login links and allocating credits can all be done inside a Claude conversation, according to a plugin listing in the Claude marketplace on claude.com. The user does not have to leave the conversation for any of the four tasks. The extension making this claim belongs to Lindo AI, the agency website builder platform, and it also creates websites, pages and blog posts using AI.